**One promotion, three Claude organizations: a short lesson in portability**

Consider an engineer who becomes responsible for the team's API keys. Whether a script can reflect that change depends on the kind of Anthropic organization involved.

In a Claude Console organization the answer is a role change through the Admin API, the endpoints under `/v1/organizations/*` that manage the organization. The engineer holds `user`, which is limited to the Playground. Key management belongs to `developer`, defined as Playground access plus managing API keys. The neighboring roles would miss: `claude_code_user` adds Claude Code and `billing` adds managing billing, and neither one includes keys. `admin` would work but overshoots, since it combines all of those permissions with managing users.

The same script has no equivalent step in a Claude Enterprise (claude.ai) organization. The Console roles don't apply there. Enterprise defines a different set, and `user` and `managed` are the only roles the API can assign, so `developer` is not a value to send.

On Claude Platform on AWS the obstacle comes earlier, because the member endpoints are unavailable. The same is true of workspace members, invites, API keys and rate-limit reports. What does work on AWS is a short list: workspaces, external keys for customer-managed encryption (CMEK), telemetry destinations, and usage and cost analytics (beta).

A role-management script should therefore find out which kind of organization it is addressing first, and then choose the role name or skip the step.